**Worked example: sorting a week's leftovers into an On-Call Kit handoff**

Suppose a team runs Anthropic's On-Call Kit and the `handoff` skill, which instructs Claude on writing the weekly on-call handoff, is in use. In this hypothetical week the sweep turns up four loose ends.

*An alert fired and nobody opened a thread. A metric is trending the wrong way and no alert fired.* Cross-referencing exposes both as orphans, the same category as a lessons entry with no incident. The skill says orphans are usually the "watch this week" items. If these two are among the 1–3 things most likely to page the incoming on-call, each is listed under "Watch this week" with why it matters and a link to its pattern, a `lessons.md` tag or a reference file.

*Some diagnoses were acted on with no verification step recorded.* They count toward the rubber-stamp fraction, the share of diagnoses handled that way. The skill reads this number as the early warning that humans have stopped cross-examining.

*One incident is still open and has had no update for more than 72 hours.* That exceeds the skill's templated 72h threshold, so it goes on the zombie list in the Drift check, together with its three-leg staleness evidence per the lifecycle section of `ONCALL.md`. The entry is framed as "close it or update it", and the kit's rule 2 bars Claude from closing it.

A list of these findings would not yet be a handoff. The incoming on-call missed the whole week and has only this document for context, so rules 10 and 11 in `CLAUDE.md` (fresh reader, lead with what to do) call for work that can be started. The "Start here" line supplies it by naming the single highest-priority open item with its current state and next action. Without that line, the skill calls the result a diary.